`BetaToolError`, raised from a `catch` block in a tool's `Run` delegate, delivers your own error message to Claude through the C# SDK tool runner (beta) for the Claude API. The runner turns it into a `tool_result` with `is_error: true` and your text. Put any logging in that same `catch` block if you need to examine the failure before Claude sees it. `CallExternalWeatherService` is your own method.

```csharp
Run = async (toolUse, cancellationToken) =>
{
    try
    {
        return await CallExternalWeatherService(
            toolUse.Input["location"].GetString()!,
            cancellationToken
        );
    }
    catch (HttpRequestException ex)
    {
        throw new BetaToolError($"Weather service unavailable: {ex.Message}");
    }
},
```